**Custom request headers in the Claude Office add-in**

Organizations that run the Claude Office add-in through their own LLM gateway can have the add-in tag its traffic. The setting is `inference_headers`, a key in the add-in manifest that the `/claude-for-msft-365-install:manifest` command of the claude-for-msft-365-install plugin generates. Its value is a JSON object of extra HTTP headers, and the add-in attaches them to every request it sends to the gateway at `gateway_url`.

```bash
inference_headers='{"x-application-id":"app123"}'
```

The intended use is accounting or cost-allocation tags that a gateway expects, such as an internal application ID. Because the add-in sends the headers itself, no header-injecting proxy has to sit in front of the gateway. The key takes effect only with a gateway, and direct cloud connections ignore it.

Header values are opaque to the add-in, but some header names are reserved. `Authorization`, `x-api-key`, `Content-Type`, `Host`, `Content-Length`, `User-Agent` and `Cookie` are silently dropped, and so is any `anthropic-*`, `x-amz-*` or `x-goog-*` header. These headers carry the add-in's own auth and protocol negotiation.

A value written into the manifest is one header set for the whole organization. The same holds for two other manifest keys: `disabled_features`, which locks features for users, and `available_models`, which overrides the model picker. Per-user values of all three belong in the bootstrap endpoint, an HTTPS endpoint that the organization hosts and from which the add-in fetches per-user JSON at startup. In bootstrap, `disabled_features` takes the form of a JSON array. Anthropic's Entra app does not carry `disabled_features` as an extension attribute.